**How to map a builder brief to the 4Ds**

This exercise comes from the 4D Framework lesson of Claude Academy's AI Fluency for Builders course. It uses the builder brief, a document that learners create in the previous lesson and that holds their goals, concerns, and tasks. The 4Ds are the framework's competencies: Delegation, Description, Discernment, and Diligence.

1. **Tag the brief.** Read it through and mark every goal, concern, or task with the competency it relates to most.
2. **Count the tags.** The competency that appears most often shows where your attention is already focused. It is usually also where you will see the fastest gains.
3. **Choose a task.** Pick one item from the brief that is real and waiting for you.
4. **Write two notes before opening AI.** The first lists the competencies that apply to the task. The second describes what "good enough" looks like for this output.
5. **Take one round with AI.** The target is a useful starting point. A finished product is not the aim at this stage.
6. **Reflect on what came back.** Identify the competency that felt natural and the one that caught you off guard, then note one thing you would do differently on the next pass.

Steps 1 and 2 make up Part I of the exercise, steps 3 through 5 make up Part II, and step 6 is Part III. The order inside Part II is part of the instructions: both notes are written down first, and the AI is opened only afterward.